Using the same instant for both ends of a time range works in just one pairing when listing sessions that ran on users' machines through the Claude Platform Compliance API: `created_at.gte` with `created_at.lte`. Any other pairing with equal values, or any upper bound earlier than the lower one, produces a 400 `invalid_request_error`. Example messages are `created_at.lt must be strictly after created_at.gte.` and `created_at.lte must be at or after created_at.gte.` Move the upper bound later or drop a bound. The rule belongs to `GET /v1/compliance/apps/sessions/local`.